Dmitri maintains a support bot for a bicycle shop. To help Claude follow along, he saves every customer message and every reply in a list in his code. The bot still forgets which bike the customer mentioned, and a look at the outgoing calls shows why: each request to the Anthropic API contains only the newest question.

He has done half the work. Keeping conversation context with Claude through the Anthropic API takes two things. The first is manually maintaining a list of all messages in your code, which Dmitri already does. The second is sending the complete message history with every request. Since the API and Claude store no messages, a list that stays in the application is invisible to Claude. Once he passes the whole list on each call, the bike model from the first message is available for later answers.